The Teamtailor plugin for Claude can update job postings in Teamtailor. It supports three kinds of additions on the job side: screening questions, required skills and traits, and interview kits. The plugin's marketplace listing follows these with the description "everything a recruiter needs to keep candidates moving toward an offer."